**Reading a plugin's shares with the TypeScript SDK**

For an organization plugin, the Anthropic TypeScript SDK can enumerate its shares but has no other operation on them, so there is no method there to add or remove a share. The listing comes from GET /v1/organizations/plugins/{plugin_id}/shares in the form of a `PluginSharesPageCursor`. Supply the plugin ID and then a params object to `client.organization.plugins.shares.list` to make that request.

```ts
const pluginShares = await client.organization.plugins.shares.list(
  pluginID,
  { ...params },
);
```